"Authenticate once via OAuth, no key is stored on the server." That sentence makes two claims about a financial data plugin for AI assistants: OAuth authentication happens a single time, and the server keeps no key. It comes from the Claude marketplace listing for Finance Toolkit, a plugin that requires a Financial Modeling Prep API key for its 30+ years of financial data.